**`/compact` through `query()` in the Python Claude Agent SDK**

The `/compact` prompt condenses older messages into a summary and needs a previous `query()` to have created history. In Python, `continue_conversation=True` on `ClaudeAgentOptions` picks up that conversation. A `SystemMessage` with subtype `compact_boundary` signals completion, and its details sit under `message.data["compact_metadata"]`.

```python
from claude_agent_sdk import query, ClaudeAgentOptions, SystemMessage


async def compact():
    # Call this after an earlier query() has built history
    async for message in query(
        prompt="/compact",
        options=ClaudeAgentOptions(continue_conversation=True, max_turns=1),
    ):
        if isinstance(message, SystemMessage) and message.subtype == "compact_boundary":
            print("Pre-compaction tokens:", message.data["compact_metadata"]["pre_tokens"])
            print("Trigger:", message.data["compact_metadata"]["trigger"])
```